A donor reading a health report wonders where the numbers start out and why each clinic doesn't get its own charts. Kristy Crabtree, global lead of technology for programs at the International Rescue Committee (IRC), described the path to Anthropic.

Because of electricity issues, connectivity issues and lack of resourcing, especially in sub-Saharan Africa, a lot of data often goes into a register, she said. A register is a paper notebook holding aggregate numbers from a health facility, with entries such as: "We served four children in the zero-to-two age group with malnutrition treatment." IRC staff then go into the facility and transfer that information to Excel. Crabtree called it a very manual process and said staff don't have time to develop unique visualizations for each site on a regular, recurring basis.